**PointOne in the Claude marketplace**

PointOne is an AI-powered timekeeping and billing-compliance platform for law firms. Its listing in the Claude marketplace carries the tagline "Timekeeping and firm intelligence" and offers an "Add to Claude" link. What the listing provides is a connector, which gives Claude access to the PointOne workspace of the user who is signed in.